A developer on a study-group scheduling app wants to confirm that the identity token arriving after a Claude account login belongs to the attempt that her app just started. She was about to invent a custom marker for it.

Signing in with Claude (in beta) already has a parameter that makes this round trip: `nonce`. It is recommended, though not required, in the authorization request. The value is random and can be at most 512 characters long, and `auth.claude.com` returns it in the ID token, the token that identifies the person who signed in.

Her app generates a random value, remembers it, and sends it as `nonce` with a `scope` that includes `openid`. When the ID token arrives, the app compares the returned value with the remembered one. An app that sends a `nonce` should check it.